To update a yacht charter firm's listings, one agent browses a marina portal, runs shell commands, edits a price file and calls an in-house currency function. The developer budgeted 6,600 tokens of setup for all of it.

That figure covers only Claude's browser use toolset, `browser_toolset_20260801`, with default members. Computer use, bash, text editor and your own tools each carry their own token costs when used alongside browser use. Likewise, the computer use overhead leaves out bash and text editor tools in the same request.

On Claude 4.7 and later models and Claude Mythos Preview, the bash tool definition adds 325 input tokens and `text_editor_20250728` adds 974; on Claude 4.6 and earlier models, the figures are 244 and 745. The currency function's name, description and schema in `tools` count as input tokens too.